**Where does the proxy's hostname go?**

Devon, a backend developer, has a small proxy listening on port 8080 on his laptop and a shared one on a server down the hall. He wants Claude Code's sandboxed commands to use one of them and looks for a place to type a URL.

Claude Code's `sandbox.network.httpProxyPort` setting takes a number, a local TCP port. It suits the proxy on his own laptop:

```json
{
  "sandbox": {
    "network": {
      "httpProxyPort": 8080
    }
  }
}
```

For the proxy on another machine, Devon sets the `HTTPS_PROXY` environment variable instead of this key.

The key is unset by default, and in that state Claude Code starts its own proxy for HTTP traffic. Once Devon sets the port, his proxy handles filtering, and Claude Code no longer applies its domain lists and network prompts to traffic sent there.